Two complaints reach Ingrid, an endpoint administrator, in one week. On some machines she blocked on-device coding sessions through the MDM (device management) profile, yet they still start. On others she tried to allow them again, yet they stay blocked.

Both involve `disableDesktopLocalSessions`, the Claude Desktop on 3P (third-party) key that turns off local sessions of Code, the app's coding surface. The first group gets its configuration from a bootstrap server. Where a bootstrap server or the Admin Console delivers configuration, that configuration replaces the MDM profile's value, even if it omits this key. Ingrid has to set the key in the delivered configuration.

The second group has `true` in Claude Code's managed setting of the same name. Setting `false` in Claude Desktop's configuration does not undo that `true`, so she must change the Claude Code managed setting itself.